**Plugins in `~/.claude/skills/` are blocked**

Claude Code can load plugins from `~/.claude/skills/`, and an organization's managed settings can block them. The sign is `claude plugin enable` or `claude plugin init` stopping with `Plugins from ~/.claude/skills/ are blocked by your organization's managed settings`. The message names `strictKnownMarketplaces or blockedMarketplaces` and describes the change to request from your administrator: put `{"source":"skills-dir"}` in the first or take it out of the second. The source name that represents this directory in policy is `skills-dir`.